**Why did Claude's `count_tokens` call fail on an embedded image instead of returning a number? The block is base64 and has `"oversized_image": "error"`.**

That setting may be the cause. When an embedded image block sets `"oversized_image": "error"`, Claude's token counting endpoint applies the same check as the Messages API: an image block that message creation would reject is rejected at count time in exactly the same way. The counter does not skip the check just because no message is being created. If the setting triggered your failure, expect the same rejection when you send that block to the Messages API, and deal with the image before making the real request.